A hobbyist writing a GTK video viewer is about to hand-code a loop that turns every Zoom frame into red, green and blue pixels, and she asks whether that step is needed. In the GTK example of the partner-built Zoom plugin (anthropics/knowledge-work-plugins), it is not. `VideoRenderer::renderFrame` gives the YUV data straight to `SDL_UpdateYUVTexture`, because SDL handles the color conversion. The class keeps `SDL_Window`, `SDL_Renderer` and `SDL_Texture` pointers as members, named `m_window`, `m_renderer` and `m_texture`. After the texture is updated, three calls clear, copy and present the picture.

```cpp
void VideoRenderer::renderFrame(const unsigned char* yuvData, int width, int height) {
    SDL_UpdateYUVTexture(m_texture, nullptr,
        yuvData, width,
        yuvData + width * height, width / 2,
        yuvData + width * height * 5/4, width / 2);

    SDL_RenderClear(m_renderer);
    SDL_RenderCopy(m_renderer, m_texture, nullptr, nullptr);
    SDL_RenderPresent(m_renderer);
}
```